The common lifecycle of the Zoom Probe SDK has six steps, according to the probe-sdk skill in the partner-built Zoom plugin for Claude:

1. Initialize `Prober` / `Reporter`.
2. Request media permissions and enumerate devices.
3. Run targeted diagnostics.
4. Run the comprehensive network diagnostic and stream stats to the UI.
5. Produce the final report and apply readiness gates.
6. Stop and clean up.

This pattern applies to preflight checks before a meeting or session workflow.